When a C++/CLI wrapper exposes native types in its public API, the partner-built Zoom plugin's Video SDK Windows guide recommends switching to `void*` or wrapping the type in a managed class; the symptom is the compiler error `C3767: candidate function not accessible`. A different mistake, leaving out the native .lib, is corrected by listing that library in Linker → Input → Additional Dependencies. That omission shows up at link time as `LNK2020: unresolved token`.